`allowedMcpServers` and `deniedMcpServers` are the Claude Enterprise settings that control which MCP (Model Context Protocol) servers Claude Code is allowed to use. A separate file, `managed-mcp.json`, deploys pre-approved MCP servers across the whole organization. Claude Console/API offers no native UI for either task; on Console, such settings have to be pushed to developer machines through MDM (Jamf, Intune) or config management (Ansible, Puppet).